Devon has accepted a job in New York and hears from a classmate that there is an extra test on local law. He wants to know whether a weak result on it would drag down his main score.

The `bar-prep-questions` skill in the Law Student plugin of Anthropic's claude-for-legal repository distinguishes two structures built on the Uniform Bar Exam (UBE). A pure UBE jurisdiction administers the exam's three parts, the MBE, MEE and MPT, under one set of rules and tests no state-specific content. Many UBE states also require a separate state law component, and the skill's examples are the NY Law Exam and the DC Mandatory Course.

According to the skill, these components are pass/fail or supplementary and are not graded into the UBE score. By that account, Devon's extra test is a separate requirement that stays outside his UBE number.